Suppose Claude Code is an hour into a refactor in your terminal, or the job relies on a database that exists only on your laptop, and you have to leave. The work should stay on that machine, with you checking in from a phone or browser. The option that fits is Remote Control. Leave the computer powered on and the `claude` process alive, because the session runs locally the whole time. You need a Pro, Max, Ultra, Team, or Enterprise plan rather than an API key, and Team and Enterprise users need an Owner to enable Remote Control in Claude Code admin settings first.